Priya, a platform engineer at an energy company, deployed Claude for Excel and Word through Amazon Bedrock. Her manager asks her to keep Claude away from files with certain Microsoft tags, and she is unsure where to configure that.

How the add-ins are managed or connected decides the answer. Sensitivity label blocking in Claude Organization settings, which stops Claude for Excel, PowerPoint, Word, and Outlook from reading content with chosen Microsoft Purview labels, is an Enterprise plan feature. It applies when people sign in with an account in the Claude organization.

Organizations that connect through Amazon Bedrock, Google Cloud Vertex AI, Microsoft Foundry, an API key, or a gateway use `access_policies` instead, so that is Priya's route. A third case exists: an organization that manages the add-ins from the Enterprise Admin Console sets document access policies on the console's Office Agents page instead.